**Q: I'd like the reconciling items grouped the way my team reviews them. Do I have to re-sort what Claude Cowork gives me afterward?**

You can skip the re-sorting by stating your own classification in the prompt. Tell Claude Cowork the categories once, and the recon workbook comes back already sorted that way. For an intercompany reconciliation, a line like this does it:

```
sort the differences into timing, rounding, and true breaks
```

Those three buckets are your classification, and one mention is enough. The named categories are also useful later in the same prompt, where you can ask Cowork to draft a journal entry for every true break.